**Writing my own adapter for hillclimb eval reports. What's the minimum for an entry in `metrics`, and how does it connect to the scores?**

In the `hillclimb/v2` schema for `state.json`, the file your adapter hands to the renderer that builds `report.html`, a `Metric` has the shape `{ id, label?, kind, scale?, better? }`. The `id` is required, and it is the connection you're asking about: it is the key used in `scores{}`. `kind` is the other field without a `?`, while `label`, `scale` and `better` can be left out.

```json
{ "id": "cites_doc", "kind": "binary" }
```

With this entry, the score for the criterion is stored under the key `cites_doc` in `scores{}`.